After being woken twice by alerts during planned releases, a payments engineer wants paging rules that allow for known noise. The fictional `ONCALL.md` in anthropics/oncall-kit's run1-webshop example lays out paging policy as a table: signal, page-when threshold, sustain time, and exemption.

Three exemptions show the pattern. Checkout error rate pages above 2% for over 5 minutes, but inside a posted deploy window it is logged and watched, paging anyway above 5% or past 15 minutes. Card decline rate pages above 2× the same-hour 7-day baseline for over 10 minutes, unless the processor status feed already declares an incident, in which case it posts to the existing thread. Webhook relay queue age pages above 120 s for over 10 minutes, except during the nightly import window, 02:00–03:00 UTC. All figures are illustrative.